# Post-incident review: a history trimmer that broke async tool calls

**Background.** Our support agent uses async tools in the Claude Messages API. A custom tool answers a call first with a running result (a `tool_result` block with `status: "running"`) and sends later output as late results. A new trimming step in our client produced three kinds of 400 `invalid_request_error`.

**Failure 1: the call disappeared.** The trimmer dropped old messages, including everything before a `compaction` block. When a long export finished, its late result was rejected with ``unexpected `tool_use_id` found in `tool_result` blocks``. That message means the result isn't a call's first result and no async call in `messages` carries its `tool_use_id`. We ruled out two other explanations. A wrong ID only needs correcting. On a message thread that contains the call, the late result must come before any text in the continue request's first message. Neither applied, so we restored the call and its results from our stored copy. For conversations with no copy, we dropped every result of that call.

**Failure 2: Claude's turn disappeared.** The trimmer also discarded responses that were empty or cut off by `max_tokens`. Two results for one call then had no response from Claude between them, and the API returned `each tool_use must have a single result`. Two consecutive progress updates (late results that are still running) cause the same error.

**Failure 3: an answer disappeared.** The trimmer treated results for the wait tool, which is named `wait`, as noise and removed them. The API returned `` `tool_use` ids were found without `tool_result` blocks immediately after ``. Each call in a response needs its result in the very next message, ahead of any other content. Wait calls are included, even the one in the last response.